**Q: Writing the response handler for a new Claude Haiku 5.5 service. Besides the normal finish, is there a case where the model just won't answer that I should code for?**

Yes. Safety classifiers can decline a request on Claude Haiku 5.5, which is new compared with Claude Haiku 4.5. A declined request comes back with:

```
stop_reason: "refusal"
```

Your client has to handle that value itself, because server-side fallback isn't available for Claude Haiku 5.5. Add a branch for it and decide in your own code what the service does next.

There is a prompt change to make as well. Remove any instructions that ask the model to write its reasoning, including ones left over from prompts written for Claude Haiku 4.5.